A university lab manager, Dr. Okafor, is building a small internal form so that she can change lab members' standing in the lab's Anthropic organization. She needs to know what choices to put in the dropdown.

The form can call the Claude API's beta Update User endpoint, `POST /v1/organizations/users/{user_id}`. Its only body parameter is `role`, the new role for the User, and it has five possible values: `"billing"`, `"claude_code_user"`, `"developer"`, `"managed"` and `"user"`.

Not every organization accepts all five; the accepted values depend on the organization type. Console and API organizations take `user`, `developer`, `billing` and `claude_code_user`, while Claude Enterprise organizations take `user` and `managed`. Dr. Okafor should list only the values for her organization's type, and send the chosen one as a body such as:

```json
{"role": "developer"}
```